**`--scaffold` and `--allow-tools`**

`--scaffold` and `--allow-tools` are opt-in flags of `claude plugin eval` (Claude Code v2.1.269 or later), and each applies to the run it is passed for. `--scaffold` lets a case's `scaffold_script`, which supplies files and git state, execute. `--allow-tools` grants tools beyond the read-only set. Neither a case's `allowed_tools` field nor a skill's own `allowed-tools` frontmatter can widen either opt-in. One exception exists: a mod in the plugin can still allow a call that goes beyond a grant, unless Claude Code's built-in guard blocks it.